**Q: Are skills inside a mounted GitHub repo reviewed or approved before a Claude Managed Agents agent follows them?**

They aren't. In Claude Managed Agents (beta), an agent that has the `read` tool loads skills from the `.claude/skills` directory of a mounted GitHub repository and treats them as agent instructions. No review step sits between mounting the repository and those skills being loaded. In practice, whoever can write to that directory can supply instructions to your agent. The concern applies whatever tools the agent holds, so the recommendation is to mount only repositories you trust. Keep in mind that `read` is one of the eight built-in tools the agent toolset enables by default, so an agent has it unless you disabled it.